One model, or even one time of day, can appear systematically worse in an eval simply because rate-limit and overloaded responses were never retried and were logged as failures. A harness should therefore retry on those responses. It should also store how many retries each trial needed, because that count lets the retries be kept out of latency measurements. Anthropic's eval-audit-and-sweep skill has Claude look for retry handling during its Phase 1 audit, under the checklist item named "Transient errors are retried".